**Q: My tasks are genuinely difficult, so I set Claude's effort to `high` everywhere. That's the safe call, right?**

Difficulty alone does not establish that you need `high`. On one deep-research benchmark in Anthropic's published results, scores stayed nearly level across `low`, `medium` and `high` while cost per task climbed. The additional spend bought almost no accuracy there, even though the work was hard.

The only way to know for your workload is an effort sweep: replay the same sample requests on the same Claude model, changing only `output_config.effort`, and compare accuracy with cost per task. Test each level in a separate session, and include a case you know is hard. This applies to Claude API models that expose the effort parameter.